**Q: My instinct is one script that defines the agent, defines the environment, and starts a session, all in a row. Is that how a Claude Managed Agents integration is normally laid out?**

Split it into two clearly separated parts. The setup part defines the resources: the agent (tools, skills, model and system prompt, reusable and versioned) and the environment (the sandbox, reusable across agents). You write those as files and sync them with `ant apply`, which records their IDs in `claude-lock.json`.

The runtime part runs sessions, one per run. It creates the session, opens the event stream, sends the kickoff and handles events. Copy the agent and environment IDs into your app's config or environment variables once, so the running app does not depend on the lockfile.